A travel-planning assistant lets users pick among several Claude models, and some questions need fresh information from the web or a quick calculation run as code. Its developer keeps a hand-written table of which model can search and which can run code, and the table goes stale whenever a model is added.

The Models API on Claude Platform can replace that table. Since October 6, 2026, both `GET /v1/models` (the list of models) and `GET /v1/models/{model_id}` (a single model) return `capabilities.server_tools`. This field reports, for each model, whether it accepts the web search tool and whether it accepts the code execution tool.

The assistant can call `GET /v1/models` when it starts, read `capabilities.server_tools` on each model, and attach web search or code execution only to requests for models that accept them.